**AWS sent me over to an Anthropic portal that wants an "application token". Where was I supposed to get that?**

It comes from the Amazon Bedrock console, partway through requesting zero data retention (ZDR) for your end customers. Signed in to the AWS account that you're setting up, open **Trusted access programs** and click **Request access** on the **Zero Data Retention for Platforms** card. Click **Generate token** and copy the application token before clicking **Continue to Anthropic**.

AWS then opens the Anthropic Verification Portal. Paste the token when the portal asks for it and click **Continue**. Should the console page lack the program or the **Request access** button, request access with the AWS CLI.